**Checklist: before sharing a chat or artifact that used Personal Finance**

Personal Finance in Claude, in beta on Pro, Max, and Ultra plans in the US, gives Claude read access to linked accounts through Plaid, a network that connects apps to banks. Go through these points before you share anything from a chat that used those accounts.

- **Know what data Claude could have drawn on.** For shared accounts it can read bank names; account names, types, and last four digits; balances; credit limits; and up to 24 months of transactions with amount, date, merchant, category, and the bank's description.
- **Look for full account numbers.** Plaid supplies only the last few digits of each number, usually four. A bank that writes a full number into an account's name or a transaction's description may expose it to Claude there.
- **Read the whole chat before sharing a link.** The link shows your messages and Claude's replies, including any figures from your accounts. It can also show a chart or artifact that Claude made.
- **Expect a prompt before publishing.** Claude asks before it publishes an artifact from a chat that used your linked accounts, and that artifact may include data from your bank accounts.
- **Delete the artifact separately.** It stays until you delete it, even if you delete the chat it came from.
- **Assume figures are visible.** Any figures in an artifact, saved ones included, are shown to everyone who opens it.
- **Remember whose accounts an artifact can read.** An artifact can read the linked accounts of the person who opens it, provided that person has Personal Finance and allows Plaid.